Store managers at a retail chain ask questions in plain English, and a Claude API feature turns them into SQL queries. The analyst tests four different prompts, and all four score roughly zero. Her first draft of the report says that the task is beyond the model.

That conclusion is premature. When every variant scores about 0% on an eval, the cause is more often a bug in the case or in the grader (the code or judge that decides pass or fail) than a genuinely impossible task.

She should inspect the cases and the grader before reporting anything. A quick spot-check is to run each case's reference answer through the grader. If the known-good SQL also fails, the eval is broken, and the four zeros say nothing about the prompts.